Compatibility with non-conforming peers is a common reason for an implementation to order messages differently from its written protocol definition. When such a departure appears deliberate, and deciding between intended and unintended early reachability depends on evidence absent from the code, Claude is instructed to pause and put the question to the user. This rule belongs to the Early Reachability Audit, stage 2 of attack-surface-analysis in the Claude Security plugin for Claude Code.